**A secrets file that the Agent Proxy can read but not alter**

On a Linux VM, the account that runs Claude Code's self-hosted Agent Proxy should have read access to the proxy's secrets file and no ability to modify it. Root ownership, the `agent-proxy` group and mode 640 achieve that:

```bash
sudo install -m 640 -o root -g agent-proxy secrets.yaml /etc/agent-proxy/secrets.yaml
```

A Kubernetes deployment delivers the file another way. Substitute the proxy's cluster context and namespace, and run from the file's folder:

```bash
kubectl --context '<context>' -n '<namespace>' create configmap agent-proxy-secrets-file --from-file=secrets.yaml
```

That creates a ConfigMap named `agent-proxy-secrets-file`.